**Citations on Google Cloud: Anthropic managed or Google managed?**

*I've built with Claude's citations on the Claude API for a while and am now moving to Google Cloud. My understanding is that only the Anthropic managed offering has citations. Correct?*

That's not correct, since both variants have them. Claude Models on Google Cloud (Anthropic managed) and Claude Models on Google Cloud (Google managed) each support citations, the feature that returns the exact passages of your documents behind each claim in Claude's answer. In both cases the feature is reached through the Messages API, covers all models, and has stable status. That matches the availability you know from the Claude API, so needing citations doesn't force you toward one Google Cloud variant over the other.